**Q: Agent Proxy VM for Claude Code: what machine do I need, and does Arm work? What info should I collect first?**

Arm works if it's 64-bit. The self-hosted Agent Proxy (public beta) needs a Linux VM with an x86-64 or 64-bit Arm CPU, kept separate from your self-hosted runners. Running it in a Kubernetes pod is also possible and has its own steps.

Gather these values before starting, because the setup steps use them:

- The proxy's address and port
- The address range of your runners
- The network you connect from
- Every host and port that sessions call, along with each private certificate authority (CA) involved